A credential ID that used to work can start returning `404` in the beta Claude Tag API for Claude Enterprise organizations. One reason is that someone replaced the credential's secret in claude.ai. Another is that the credential was already deleted: for any resource in this API, the target no longer exists after a successful deletion, so `404` is the response to a repeated `DELETE`.